Every so often, a contractor's WinForms video kiosk crashes when the native library reports an event back to his C# side. His native listener class needs a reference to the managed wrapper that survives garbage collection.

The UI Integration Guide for Zoom Video SDK Windows, in the Zoom plugin of anthropics/knowledge-work-plugins, solves this with `gcroot<T^>`, a C++/CLI template included through `<vcclr.h>`. It lets a native class hold a GC-safe reference to a managed object, so native code can call back into managed code:

```cpp
#include <vcclr.h>  // For gcroot

class NativeEventHandler : public INativeEventListener {
private:
    gcroot<MyLibraryWrapper::ManagedWrapper^> m_managed;  // GC-safe ref
};
```

The guide marks this as critical. `gcroot<T^>` prevents the .NET garbage collector from moving or collecting the managed object while native code holds the reference, and without it, callbacks will crash.